On the build machine of a board-game review site sits a copy of the `voyageai` Python package that someone installed long ago and never upgraded. The team now wants to match reviews to similar games by meaning, and a developer has just generated a model API key in MongoDB Atlas. She asks whether the installed copy will do.

It depends on the version. A model API key from Atlas requires `voyageai` version 0.3.7 or later, so anything older needs upgrading first. This command installs or updates the library:

```bash
pip install -U voyageai
```

The package is the official Python library for Voyage AI, the embeddings provider that Claude Platform's guide walks through, since Anthropic does not supply an embedding model. Embeddings are numerical representations of text that let code measure semantic similarity. After the upgrade, `voyageai.Client()` reads her key from the `VOYAGE_API_KEY` environment variable.